Image analysis came to Claude Haiku 3.5 on February 24, 2025, when Anthropic added vision support to that model. A token-efficient tool use implementation, meant to improve overall performance with tools, was released on the Claude Platform the same day. The new model launched on that date could answer almost instantly or lay out its extended thinking step by step, and it was named Claude Sonnet 3.7.